**Check the last response before using it**

A single response from an Anthropic SDK may look final and still stop short of the full answer. Perhaps the turn spent every resuming request that the client's limit allowed, or perhaps the Claude API issued no resumption token for it. Either way, the application has to inspect what came back. This caution applies whenever the SDK's auto-resume helper manages Resumable Messages, the beta feature that continues paused turns.